Priya builds a meal-planning assistant on Amazon Bedrock and keeps each customer's likes and dislikes in a text file that she pastes into every new run of the agent. She wants a proper place for those memories and a way to hand it to the agent's session.

Claude Managed Agents on Amazon Bedrock (beta) has an object for this, the `memory_store`. It is a named container for agent memories, and a store is attached to a session through the session's `resources[]`. A store carries a `name` and a `description`; one example is named "User Preferences" and described as "Per-user preferences and project context." Its ID has the form `memstore_...`.

When Priya no longer needs a store, `POST /anthropic/v1/memory_stores/{memory_store_id}/archive` archives it, and that step is permanent.